**Giving a fresh verifier what it needs to judge findings**

Deciding whether a reported bug is real, and how severe it is, takes both the claimed findings and the trust boundaries they cross. In the Claude Cookbook's vulnerability detection agent (Claude Agent SDK for Python, April 22, 2026), that check runs as a new, stateless `query()` call, so both texts are pasted into its prompt with an f-string that ends like this:

```python
## Threat model
{threat_model}
## Raw findings
{findings_text}
```

Here `threat_model` holds the first stage's output and `findings_text` holds what the find agent reported. This call is the pipeline's triage step, and the prompt variable is `TRIAGE_PROMPT`.